**Q: What goes in the response when my MCP server hands back a task? Can I reply first and record the task afterward to save latency?**

With the MCP Tasks extension, a server that decides a request will be long-running returns a `CreateTaskResult`: a response with `resultType: "task"` and a `Task` object. That object contains:

- a unique `taskId`
- the initial status
- `ttlMs`, the task's TTL
- `pollIntervalMs`, the suggested polling interval

Replying first is not allowed. The task must be durably created before the response is sent, and the client then uses the `taskId` to poll with `tasks/get`. Send this response only to a client that declared `io.modelcontextprotocol/tasks` in its per-request capabilities.